**The app's domain in Linked billing**

An app's domain, in Linked billing (Claude Platform OAuth, beta), is the domain of its homepage. "Domain" here means the hostname with any leading `www.` removed: the homepage `https://www.example.com` gives the domain `example.com`. After the organization proves that it controls a domain, the proof applies to that domain and to its subdomains, such as `auth.example.com`, and the domain remains proven.